**Claude Code in CI: covered in the Advanced Patterns webinar?**

Yes. Anthropic's on-demand webinar "Claude Code Advanced Patterns: Subagents, MCP, and Scaling to Real Codebases" describes where teams are putting Claude Code in their CI (continuous integration) pipelines. It names automated PR review, meaning review of pull requests, along with test generation. It also covers patterns that catch regressions before a human sees them. The CI material sits alongside the webinar's other topics, which are subagents and hooks, MCP integrations with internal services, and strategies for large repositories, and it is aimed at people who have already completed their first tasks with Claude Code.